**Q: Monthly Claude API credit per subscription plan? Just the numbers, please.**

All amounts are in USD per month:

| Plan | Included Claude API credit |
| --- | --- |
| Max | $100 |
| Ultra | $200 |
| Team, per Standard seat | $20 |
| Team, per Premium seat | $100 |

Team credits aren't handed out seat by seat. They go into one pooled balance, and that pool tops out at $500 a month. The discounted Team plans, Nonprofit and Scientists, use the same per-seat figures as a regular Team plan. A research group on the Scientists plan with four Standard seats and one Premium seat would therefore receive $180 a month.